From a shell, rejecting a pending spend limit increase request takes two variables: `SPEND_LIMIT_INCREASE_REQUEST_ID` for the request and `ANTHROPIC_API_KEY` for authentication. The command sends `{}` as its JSON body and includes three headers, among them the optional `anthropic-version` with the value `2026-10-21`.

```bash
curl https://api.anthropic.com/v1/organizations/spend_limit_increase_requests/$SPEND_LIMIT_INCREASE_REQUEST_ID/deny \
    -H 'Content-Type: application/json' \
    -H 'anthropic-version: 2026-10-21' \
    -H "Authorization: Bearer $ANTHROPIC_API_KEY" \
    -d '{}'
```

The operation it reaches is the Claude API's Deny Spend Limit Increase Request endpoint, part of the beta organization API.